**Q: Trying to work out how often Claude Code hooks run. Is it every message, every tool call, or what?**

That depends on which event you attach to. Claude Code hook events fall into three cadences:

- **Per session:** `SessionStart` and `SessionEnd`.
- **Per turn:** `UserPromptSubmit`, `Stop`, `StopFailure`, and `Interrupt`.
- **On every tool call inside the agentic loop:** `PreToolUse` and `PostToolUse`.

The tool-call cadence has one exception worth remembering. Calls to `EndConversation` skip both `PreToolUse` and `PostToolUse`, so a hook on either event never sees them. If a single turn involves ten other successful tool calls, the tool-call events fire for each one, whereas the per-turn events follow the turn as a whole.